`files.upload`, reached as `client.beta.files.upload` in the Ruby SDK, takes a local file in its `file:` keyword as a `Pathname`. Load that class first with `require "pathname"`. The method returns an object with an `id`, and that value is what a Claude Managed Agents (beta) file resource uses as its `file_id` when the file is mounted in or attached to a session.

```ruby
require "pathname"

file = client.beta.files.upload(file: Pathname("data.csv"))
puts "File ID: #{file.id}"
```